Up to 50 events can be seeded into a Claude Managed Agents session at the moment it is created, provided each is either a `user.message` or a `user.define_outcome`. Developers copying a payload from a scheduled deployment should watch for `system.message` entries, which are allowed in the deployment's list but not in a session's. These limits govern the `initial_events` field of the session create request.